**Making unfinished proof steps easy to find**

So that open steps can be found with grep and a later reviser knows exactly where to look, unfinished parts of a proof are flagged at the spot where they occur. Collecting them in a separate list is ruled out. The marker takes the form `[GAP: specific description of what remains]` and applies to any step that cannot be fully closed. This convention is written into the prompt that Anthropic's math-olympiad skill gives its reviser agent, which fixes proofs after verification finds a hole.